"AI roles as Delegation outcomes", a lesson in the Claude Academy course "AI Fluency for Creative Work", has three learning goals. By the end, learners can distinguish five common Delegation decision outcomes. They can make more intentional decisions about whether AI-generated material appears in the final work the audience encounters. They can also map their own AI touchpoints, the places where AI shows up in their practice, to the roles those touchpoints occupy.